Fallback credit, a Claude Messages API beta, bills previously cached tokens at the cache read price when a refused request is retried on another model with the refusal's token. A worked case shows the size of the effect. Take 100,000 cached tokens and a fallback model with an input price of $5 USD per million tokens. Caching those tokens again comes to $0.625 USD if the token is missing and $0.05 USD if it is sent. The numbers illustrate one case only, since cache read prices vary from model to model.